The team behind a school-administration connector has three separate screens in Claude: a timetable, a gradebook and a room booker. They would like teachers to open each one directly and ask whether they need three connectors for that.

One remote connector is enough. A connector can mark several of its tools as global entry points, and Claude can list one MCP App on the Artifacts page for each marked tool. Each tool gets the `openai/ui` key with a `global` entry in `entrypoints` and keeps its own `ui.resourceUri` in `_meta`.

Marking many tools has a catch. When many tools on one connector are marked, some of its apps may not get a tile on the Artifacts page, even if they meet every condition. Entry points also require a Verified or custom connector, organization access and the unified Claude experience.